**Some of my fixes are tested, some aren't. How do I show that to reviewers?** *We're stopping our Claude Haiku 5.5 bot from rewriting old turns, which invalidates its earlier thinking.*

Deliver one diff per cause, numbered in the order of application, and give each a tag. A preserved-thinking migration on the Claude API uses three:

- *applied and measured*: the change is in, and you replayed the conversations to measure it;
- *proposed*: not applied, with the expected effect stated;
- *needs an eval*: the fix affects behavior and no eval exists for it (safety fixes aside).

Show the break share, the share of conversations whose thinking broke, before and after each diff. The production setting, `"error"` or `"drop_block"`, is its own last diff and needs explicit approval.